**Code review: a GitHub Actions issuer for self-hosted Claude Managed Agents**

The pull request lets GitHub Actions workflows call our self-hosted Claude Managed Agents server with OpenID Connect (OIDC) tokens. The author started from our Okta entry in the settings file and changed only `name` and `issuer_url`. The Okta entry reads:

```yaml
auth:
  issuers:
    - name: okta
      issuer_url: https://login.example.com/oauth2/default
      audiences: [api://cma-server]
      roles:
        - group: cma-admins
          role: admin
        - group: "eng-*"
          role: developer
```

**Blocking: these `roles` can't be reused.** GitHub Actions, like Google, signs tokens for every customer under a single issuer URL. An outsider can therefore get a token for `api://cma-server`, and the `roles` entries are all that keeps that caller out.

**Choose the claim.** Set `groups_claim` to a claim whose values only our callers hold. For GitHub Actions, `repository_owner_id` is such a claim. The Google equivalent would be `sub`, since Google tokens carry no groups. Matching on `email` is ruled out because a personal account can have a company address.

**List exact values.** Each allowed value goes in quotes as a `group`, with no `*` or `?`. Remove all other `roles` entries, including `cma-admins` and `"eng-*"`.

**Keep `default_role` out.** It must not be set for a provider shared with other organizations.

Suggested replacement, with `"1234567"` standing in for our owner ID:

```yaml
auth:
  issuers:
    - name: github-actions
      issuer_url: <the iss claim of GitHub Actions tokens>
      audiences: [api://cma-server]
      groups_claim: repository_owner_id
      roles:
        - group: "1234567"
          role: user
```